**Test plan: finding requests that Claude Opus 5.6 may reject**

*Scope.* This plan exercises an application's calls to Claude Opus 5.6 (`claude-opus-5-6`) on the Claude API and records any that come back with a 400 error. Each case isolates one variable, so a failure points to a single cause.

| Case | What the request contains | Why it is tested |
| :---- | :---- | :---- |
| 1 | A plain user message | Baseline |
| 2 | Forced tool use, meaning the request obliges the model to call a tool | A setting that can return a 400 on Claude Opus 5.6 |
| 3 | Prefill, meaning the caller supplies the opening of the model's reply | Also able to produce a 400 on this model |
| 4 | Each sampling parameter the application sets | Sampling parameters can trigger the same error |
| 5 | Thinking blocks sent back after an earlier turn was edited | A changed history can cause a 400 |

*Reading the results.* Cases 2 to 4 concern request settings. Compare them with "Request requirements" in the Claude Opus 5.6 migration guide (https://platform.claude.com/docs/en/models/opus-5-6/migration-guide#request-requirements). That list is introduced with examples, so check it for other settings the application uses.

Case 5 concerns the conversation itself. Thinking blocks carry the model's reasoning, and adaptive thinking is always on in Claude Opus 5.6. The "Preserved thinking" guide (https://platform.claude.com/docs/en/build-with-claude/preserved-thinking) explains why edits to earlier turns can fail when those blocks are returned.

If case 1 fails, check data retention. Claude Opus 5.6 requires 30-day retention unless the organization is eligible to use it with zero data retention, and the Claude API answers 400 when that requirement is unmet.